**So my plan for our macOS Zoom Video SDK app is to kick off the camera and mic right alongside the join call, to save a moment. Does that match the recommended flow?**

No. The Zoom plugin, a partner-built Claude plugin in Anthropic's knowledge-work-plugins repository, places media after the join has been confirmed. Step 4 of its macOS operational sequence says "Start media after join confirmation." Media here covers the camera, the microphone and share, which the plugin's flowchart groups into one stage labeled "Start camera/mic/share", directly after "Join session". To follow this lifecycle, have the app join the session, wait for confirmation, and start media once it arrives.